Ingrid looks after a Model Context Protocol (MCP) client used by a weather research group. She wants to sort incoming server diagnostics by seriousness, and her first attempt was a home-made scale of "low", "medium" and "high" that matches nothing the servers send.

MCP Logging, the feature through which servers send structured log messages to clients, already fixes the scale. It follows the eight standard syslog severity levels of RFC 5424. From least to most severe they are:

1. `debug`
2. `info`
3. `notice`
4. `warning`
5. `error`
6. `critical`
7. `alert`
8. `emergency`

Ingrid can replace her three labels with this ordered list, noting that `notice` falls between `info` and `warning`. Logging is deprecated as of protocol version `2026-07-28`, so existing implementations SHOULD migrate to `stderr` for stdio transports or to OpenTelemetry, and new ones SHOULD NOT adopt it.